An event planner's app has to check venue availability on dozens of banquet-hall websites, each with its own calendar widget and inquiry form. The developer's handwritten scrapers break whenever a site changes its layout, and he wants a model to work through the pages for him.

All of this work happens inside webpages, which is the purpose of the browser use tool on Claude Platform. Claude Sonnet 5 supports it under this identifier:

```text
browser_toolset_20260801
```

The browser use tool comes in addition to computer use, which Claude Sonnet 5 supports through the `computer_toolset_20260801` toolset and the `computer_20251124` tool version. Since the model works with both, the developer can choose by where the task lives. Reading a venue's online calendar and filling in its inquiry form are tasks inside webpages, so `browser_toolset_20260801` is the match for this app.